A doctoral student reading her run's ledger sees the same theorem marked proved twice, once early and once near the end. In `/math-proof:siege` (math-proof plugin), this is how the judge sub-agent comes back to a goal proved earlier after a stronger, raised goal did not yield. Only the newest [GOAL] line counts, so the judge re-states the old goal as a `PROVED: [GOAL] …` line, cites its earlier entry as "entry N" or "#N", and places it after any other [GOAL] line in the block. Below it go re-stated [AUDIT] lines, the certifications from verify queries, each naming its query's locator and citing the new line's number. If `DIR/ledger.md` ends at entry 23 and the goal is the block's second line, it is entry 25. One [AUDIT] line suffices when the re-stated goal cites the earlier entry; otherwise two from separate queries are needed.